A build engineer tries to make her Windows temp folder readable to all sandboxed sessions, since an installer unpacks files there. The request is refused, and she asks which additions are allowed.

Anthropic Sandbox Runtime (Windows alpha) accepts extra directories for its profile read grant, for example through `srt-win profile grant --include <path>`, but it screens them. An inclusion that is an excluded path, or that lies inside one, is refused. The temporary directory and anything within it are refused too, which explains her result.

A directory that sits above an excluded path is treated differently. It is admitted, but it is not granted whole with one inheriting entry. Its children are granted one by one, so the excluded path beneath it does not become readable.